# Glossary for Agent Skill Authors

These terms come up when writing Agent Skills, which give Claude task instructions through a file named `SKILL.md`.

**YAML frontmatter.** The block at the top of `SKILL.md`, enclosed by two `---` lines, that carries the `name` and `description` metadata.

**Markdown body.** The instructions below the frontmatter, for example an overview and a quick-start code sample. Frontmatter plus body in a single `SKILL.md` is enough for a basic Skill.

**Description.** The field that Claude consults when picking a Skill from what may be 100+ candidates. A Skill has exactly one, so it needs enough detail to show when the Skill applies. The remainder of `SKILL.md` covers implementation.

**Gerund form.** A verb ending in -ing, as in `processing-pdfs` or `analyzing-spreadsheets`. It is the suggested style for Skill names because it plainly states the activity or capability on offer. Noun phrases (`pdf-processing`, `spreadsheet-analysis`) and action-oriented names (`process-pdfs`, `analyze-spreadsheets`) are acceptable too.

**Progressive disclosure.** An arrangement in which `SKILL.md` works like an onboarding guide's table of contents, sending Claude to detailed material as needed. The body should stay below 500 lines for optimal performance, with content split into other files as that limit approaches.

**Loaded when triggered.** How `SKILL.md`, the main instructions, reaches Claude in Anthropic's example `pdf/` Skill directory.

**Loaded as needed.** How that directory's `FORMS.md` (form-filling guide), `reference.md` (API reference) and `examples.md` (usage examples) reach Claude.

**Run, not loaded.** The treatment of a utility script such as `scripts/analyze_form.py`. The same `scripts/` folder holds `fill_form.py` for form filling and `validate.py` for validation.